**One model, more than one retirement timetable**

Two teams calling the same Claude model cannot assume they share a retirement date if one uses an Anthropic-operated platform and the other a partner-operated one. Anthropic's deprecation covers the platforms it operates, while each partner-operated platform fixes a schedule of its own. This split applies to Claude Opus 4.5, the sole extended-thinking-only model with support for the `effort` parameter. It is deprecated on Anthropic-operated platforms, and its timing elsewhere is the partner's decision.